Raj drew up a staffing plan for his procurement team in January that counted only project work, filled every hour, and hasn't been opened since. By April it no longer matches reality.

The tips in the capacity-plan skill of Anthropic's Operations plugin speak to each mistake. First, include all work: BAU (business as usual), projects, support and meetings, because people aren't 100% available for project work. Second, plan for buffer by targeting 80% utilization, the share of hours allocated, since 100% means no room for surprises. Third, update regularly, with a monthly review, because capacity plans go stale fast. Raj can rebuild his plan with `/capacity-plan`, list the team's routine work and meetings alongside projects, aim for 80%, and revisit it every month.